**Q: Forty turns into a support chat, my app has to switch Claude Fable 5.2 to a new set of rules. I normally just overwrite the system prompt. Still fine?**

No, overwriting it is risky on this model. Continuing a stored conversation with a modified `system` value can fail the prefix check, and Claude Fable 5.2 returns a 400 error for a request that fails it.

Put the new rules in the newest turn instead, leaving `system`, `tools`, and the earlier messages as they were. A second route exists wherever mid-conversation system messages are available: append a system message carrying the new rules to the conversation. That feature isn't offered everywhere, so confirm you have it before building on it.